**Q: New to evals here. If a case hangs or fails partway through a run, is the Claude API skill's starter runner going to cope, or is that plumbing on me?**

That plumbing ships in the starter runner, `shared/evals/report/runner-scaffold.mjs`. It has five run safeguards:

- Jittered backoff.
- A wall-clock ceiling per case, which limits how long any one case can take.
- A served-model assertion, a check on the model that served the request.
- A failure sidecar, a separate file where failures are recorded.
- A harness-integrity gate, which compares a recorded sha of the harness files.

The gate makes the first run exit with code 2 until you, the user, run the script once with `--approve-harness`. Your own work is filling in `loadCases`, `runCase` and `gradeCase`.